**Q: When I add a new condition halfway through a prospecting conversation with the Common Room plugin, is Claude meant to start the search over from scratch?**

No. The Common Room plugin's Prospector usage guide describes an approach it calls iterative refinement. Claude is told to start with the user's initial criteria and then accept follow-up refinements as filter adjustments, "not a fresh search". Suppose you begin with "Find fintech companies in London I haven't talked to" and then ask to narrow by company size. Under the guide, the size condition adjusts the filters on the search already in progress, and your original criteria remain the starting point.